**Decision guide: is code execution the right tool for this job?**

Code execution is the Messages API tool that hands Claude a container on Anthropic's side for running its own Python. Claude's reply comes from what that Python prints. Three questions help in deciding whether to use it.

**Does the question need math across many files?** That kind of question is a job for code, and code execution is how Claude does it. Consider an engineering firm with 12 pump stations and one CSV file per station, each containing a year of flow readings. The firm asks whether any station ever exceeded its design capacity, and on which occasions. Answering means comparing readings against capacity in every file, which suits a program.

**Who should run the code?** Code execution is a server tool, so it operates on Anthropic's infrastructure. Choose it when you want Claude's Python to run there. You will not write a handler, and your application will not return a `tool_result` for it.

**Does your platform offer it?** As of October 2026, code execution is available in four places:

- the Claude API
- Claude Platform on AWS
- the Claude models on Google Cloud that Anthropic manages
- Microsoft Foundry deployments hosted on Anthropic

Two of those entries carry a condition. On Google Cloud, the list covers the models managed by Anthropic. On Microsoft Foundry, it covers the deployments hosted on Anthropic. Confirm that your deployment matches one of the four entries before you plan around the tool.